The `notes` array in the example metadata of Anthropic's clinical trial protocol skill, found in Step 4 of the `anthropics/life-sciences` repository's protocol workflow, labels the generated protocol a draft and lists the reviews it still needs. The relevant entries are:

```json
"DRAFT for planning purposes",
"Requires biostatistician review",
"Requires clinical expert review",
"Requires IRB approval",
"Requires FDA feedback"
```

IRB here means Institutional Review Board. These notes remain in the example even though it shows all sections as generated.